# Design note: an MCP adapter layer for a Claude application

**Context.** Our Python service keeps its own Model Context Protocol (MCP) session, `mcp_client`, already initialized. It calls `claude-opus-5-6` through an `AsyncAnthropic()` client named `client`. Sibling services use Go, Java and C#.

**Decision.** We write no MCP-to-Claude conversion code. The adapter relies on the Anthropic SDK's client-side MCP helpers, imported in Python from `anthropic.lib.tools.mcp`.

**Tool execution.** The SDK's tool runner executes tools automatically, so the adapter only lists the tools, wraps them with `async_mcp_tool` and awaits the final message from `until_done()`:

```python
from anthropic.lib.tools.mcp import async_mcp_tool, mcp_resource_to_file

tools_result = await mcp_client.list_tools()
runner = client.beta.messages.tool_runner(
    model="claude-opus-5-6",
    max_tokens=1024,
    messages=[{"role": "user", "content": "What tools do you have available?"}],
    tools=[async_mcp_tool(tool, mcp_client) for tool in tools_result.tools],
)
final_message = await runner.until_done()
```

**File uploads.** When a server resource must become an uploaded file, the adapter reads it by URI, converts it with `mcp_resource_to_file`, and records `uploaded.id`:

```python
file_resource = await mcp_client.read_resource(uri="file:///path/to/data.json")
uploaded = await client.files.upload(file=mcp_resource_to_file(file_resource))
file_id = uploaded.id
```

**Failure handling.** A conversion function fails when the Claude API has no support for the MCP value it receives. Each service must handle the form that its language uses:

| Language | Error | Delivery |
| --- | --- | --- |
| Python | `UnsupportedMCPValueError` | Thrown |
| Go | `UnsupportedValueError` | Returned as an error |
| Java | `AnthropicInvalidDataException` | Thrown |
| C# | `AnthropicInvalidDataException` | Thrown |

The Go service therefore checks the returned error after each conversion, and the other three catch an exception. Shared alert rules list all three error names, since a rule matching only the Python name would miss the rest.